At an architecture firm, Priya wants every employee's decks to carry the firm's look. She also keeps a separate style for one client's proposals that only she needs.

Claude Desktop on third-party (3P) supports two kinds of design system, which is a folder of files that gives Claude a brand's colors, type, logos, and rules. For the client style, Priya can add one on her own computer. Any user can do this in Settings, only the person who added it can use it, and she updates it by choosing the folder again or asking Claude.

For the firm's look, an admin sets up a design system for the organization as a plugin. It reaches all users that the admin's settings reach. To update it, the admin publishes a new version and changes the commit in the settings. Priya can have both kinds and choose which one Claude uses.